`suppress_notification=True` is an argument to the Python SDK method `client.beta.organization.spend_limits.increase_requests.approve`, and it stops the email that Anthropic sends the member by default. The method approves a pending request for a higher spend limit, given its `slir_` ID and the new `amount` in minor currency units (`"75000"` is $750.00 in USD). It belongs to the Spend Limits API for Claude Enterprise organizations only and needs an Enterprise Admin API key with `write:spend_limits`.

```python
import anthropic

client = anthropic.Anthropic()

increase_request = client.beta.organization.spend_limits.increase_requests.approve(
    "slir_01AbCdEfGhIjKlMnOpQrSt", amount="75000", suppress_notification=True
)
print(increase_request.status)
```